**Why some Claude tool responses wait for your code and others don't**

Two Claude API responses that both involve tools can look quite different. In one, Claude has already run the tool on its side and folded the results into its answer; that is a server tool. In the other, generation has paused and the application must do the work itself, then report what happened. The second case is a client tool, and it is signaled by a `stop_reason` of `tool_use` together with one or more `tool_use` blocks in the content.